**Adding a mod's hook only when it is needed**

Authors of Claude Code mods sometimes want a hook to be added at the moment it becomes necessary. Claude Code 2.1.359 (January 5, 2027) made this possible by supporting calls to `on()` from inside any hook. For mods that run on Windows, that version also extended support to that platform for the `$.audio.speak` call.